**I assumed workforce federation meant installing gcloud or some token script on each machine. Is that needed for Claude Desktop on 3P with Vertex AI?**

No. In-app Workforce Identity sign-in, which lets users reach Google Cloud's Agent Platform (formerly Vertex AI) with their corporate identity, requires no per-device preparation. Users need neither the `gcloud` CLI, nor a helper script, nor a Google identity. On the Google Cloud side, you create a workforce pool with an OIDC provider that points at your organization's IdP, then grant the pool's principals the **Vertex AI User** role on the project. After that, you register an OAuth client in your IdP and distribute the Workforce Identity keys in the managed configuration.